When Claude's sidebar lists only the last day's chats, or just the most recent ones, two routes lead to more. "Show all" goes to Library, where the remaining chats are. A filter icon, visible on hover, switches the list to the last week or to "All chats." The list with these controls is Recents, part of the new look (beta, gradual rollout on Free, Pro, Max and Ultra) for Claude on the web and Claude Desktop.